A search across email, chat, documents and wikis depends on knowing which tools are connected over MCP, how a missing one gets added, which to weight first and what to do about rate limits. Anthropic's Enterprise Search plugin, published in the anthropics/knowledge-work-plugins repository on GitHub, covers these four concerns in one skill, which carries the setting `user-invocable: false`. That skill is named source-management.